`ListConnectors` is a Claude Code built-in tool that lists installed claude.ai connectors. Its availability is limited to cloud sessions, so a session of any other kind doesn't have it. In permission rules, subagent tool lists and hook matchers, the tool is written exactly as `ListConnectors`.